**Q: I've registered the task definition for Claude apps gateway. How do I start it on Fargate, and can ECS back out a bad release on its own?**

Create the service with a deployment circuit breaker, which rolls back a deployment whose tasks keep failing. The worked AWS example for Claude apps gateway runs one Fargate task in private subnets with no public IP and a 60-second health check grace period:

```bash
aws ecs create-service --cluster claude-gateway --service-name claude-gateway \
  --task-definition claude-gateway --desired-count 1 --launch-type FARGATE \
  --deployment-configuration "deploymentCircuitBreaker={enable=true,rollback=true}" \
  --health-check-grace-period-seconds 60 \
  --network-configuration "awsvpcConfiguration={subnets=[$(echo $PRIVATE_SUBNETS | tr ' ' ',')],securityGroups=[$GW_SG],assignPublicIp=DISABLED}" \
  --load-balancers "targetGroupArn=$TG_ARN,containerName=gateway,containerPort=8080"
```

`$PRIVATE_SUBNETS` lists the subnets, `$GW_SG` is the gateway's security group, and `$TG_ARN` is the load balancer's target group. This is an example for customer-managed infrastructure, not a supported production deployment.